**Two settings-related mod refusals in Claude Code**

`disableAllHooks in managed settings` and `only managed plugins and built-in plugins run` both follow `not loaded:` in the Claude Code debug log when a mod's hooks module is refused, but their causes differ. The first means your organization turned off hooks from installed plugins. The second means either that `allowManagedHooksOnly` is set, or that `disableAllHooks` is set in a settings file other than managed settings.